An engineer at a small automation startup has to explain to his board why a newer AI model might matter for the product, beyond doing the same jobs slightly better. He looks for how another founder has put it.

Doug Tallmadge, co-founder and CEO of Gradial, made the link directly in Anthropic's case study on Gradial's use of Claude Opus 4.7: "The better the model's reasoning, the more complex the tasks we can automate." Gradial is an AI-native platform whose agents execute enterprise marketing work such as content authoring, governance and QA.

The case study ties the remark to Claude's improved reasoning in Opus 4.6 and 4.7, with which the scale of what Gradial could do grew rapidly. Tallmadge also said, "Workloads that weren't feasible previously became possible." The engineer can cite these as one CEO's account of his own company's experience.